**What a tool use block shows**

A tool use block is the part of a Claude API response where Claude requests a tool. In the Claude Cookbook tutorial on Programmatic Tool Calling (PTC), published November 24, 2025, the Python response visualizer displays four things for each block: the tool name, a unique ID beginning with `toolu_`, the caller, and a JSON input. One block from the `claude-sonnet-4-6` run names the tool `get_custom_budget`, has the ID `toolu_013oegKwjvToLwEW1daDD8av`, lists the caller as "model (direct)", and carries this input:

```json
{
  "user_id": "ENG001"
}
```